A contractor joins an agricultural-machinery dealer's project to extend a diagnostics agent that runs on the dealer's own servers. Signed in under her personal organization, she looks for a way to request entry for herself.

Access to self-hosted Claude Managed Agents is held by a Claude Console organization, so the first question is whether she belongs to one that already has it. If the dealer's organization has access and she is a member, no new request is needed: she signs in to the Claude Console at https://platform.claude.com and switches to that organization.

The route differs for a company that has no access yet. Access to self-hosted Claude Managed Agents is requested by contacting your Anthropic account team. If the contractor later wanted to run such a server for her own business, she would ask her own account team.